A veterinary clinic orders lab pickups through a courier's website that has no API, and its developer wants Claude to click through the booking form. The browser toolset in Anthropic's Python and TypeScript SDKs (in beta) fits, because it connects Claude to a browser and runs the checks you configure. It brings no browser of its own, though. Neither it nor the computer toolset ships with a browser, a desktop, a ready-made driver (the code that actually operates the browser or desktop), or a URL policy.

The developer supplies those pieces. A provider's driver from a partner integration is the quickest start. If none fits, she can implement one with an automation library such as Playwright, then write her own URL policy. The claude-quickstarts repository has an example driver that controls Chromium through CDP, but it isn't production code.